Members at Hannah's design agency say their Claude Desktop apps are not picking up the company setup. She recalls that someone switched it off during testing and wonders whether it was switched back on.

The `claude_desktop_deployment_configuration_updated` activity in the Compliance API feed (`GET /v1/compliance/activities`) holds two fields she needs. `status` describes the deployment configuration after the update: `"active"` means it is delivered to members' desktop apps, and the other values are `"disabled"` and `"unspecified"`. `version` is the configuration's version number, which begins at 1 and rises by one each time the content or the status changes.

```json
{
  "type": "claude_desktop_deployment_configuration_updated",
  "status": "disabled",
  "version": 4
}
```

If the record with the highest `version` shows `"disabled"`, the configuration is still off. Changing the status to active again would produce version 5, even with the content untouched.